Someone who wants to run a team poll, send out a survey, hold a standup or host Q&A while staying inside Claude can look to a plugin in the Claude marketplace built for team engagement and participation. That plugin is Polly, found at claude.com/marketplace/plugins/polly. According to the listing, Polly moves these participation workflows directly into Claude, so the user does not have to leave Claude to set them up.